Enterprise Frontier Safeguards (EFS) setup on Google Cloud's Agent Platform begins with a request to Anthropic. EFS is in beta, and the customer's Anthropic account team provides both access and the setup guide. A customer without an account team contacts the Anthropic sales team. The first thing to tell either team is whether data retention or data sharing is on for any Claude model in the customer's projects.